Nothing on a memory version flags it as the latest version of its memory, the text document stored at a path in a memory store. Finding the version with the current content is done by comparison instead: take each version's `memver_...` ID and match it against the ID that the memory reports. In the Anthropic Terraform provider, the `anthropic_beta_bedrock_memory` data source reports that ID in the read-only attribute `memory_version_id`.